**Checking afterward that every agent saw the clock**

After a team run, a developer may want proof that the lead and each helper were shown the elapsed-time line. The Claude Cookbook's Python recipe on multi-agent teams under latency pressure and budgets makes that possible by having its agent loop write down what every agent saw. Those records sit in the run's log, `hub.log`, labeled `[task]`, `[clock]` or `[report]`, and each one has this shape:

```python
{"seconds": round(clock.elapsed), "agent": name, "text": text}
```